**Incident write-up: highlights that landed in the wrong place (Claude API citations)**

*Symptom.* A reading app written in Python shows Claude's answers next to the documents that they cite. Links into PDFs opened one page late, and labels for single-page citations claimed two pages. Highlights in text notes were correct.

*Background.* Text notes go to the Claude API as plain text documents, which suit simple prose and are split into sentences automatically. Their citations look like this:

```json
{"type": "char_location", "cited_text": "The exact text being cited",
 "document_index": 0, "document_title": "Document Title",
 "start_char_index": 0, "end_char_index": 50}
```

PDF citations use a different shape:

```json
{"type": "page_location", "cited_text": "The exact text being cited",
 "document_index": 0, "document_title": "Document Title",
 "start_page_number": 1, "end_page_number": 2}
```

*Cause.* The app assumed that every position starts at 0 and added 1 before display. Character indices do start at 0, as do the block indices of custom content documents, but PDF page numbers already start at 1. The label code also treated `end_page_number` as the last cited page, although both end values are exclusive: the PDF example covers page 1 only, and the text example covers characters 0 through 49.

*Fix.* The app now branches on the citation `type`, with each citation held as a dictionary:

```python
def locate(citation, note_text):
    if citation["type"] == "char_location":
        return note_text[citation["start_char_index"]:citation["end_char_index"]]
    if citation["type"] == "page_location":
        return list(range(citation["start_page_number"], citation["end_page_number"]))
```

*Follow-up.* The interface now displays `cited_text` beside each link. In both citation formats that field is not counted toward output tokens.